**Sharing and viewing a screen in the Zoom Video SDK for Web**

A presenter controls a share with `startShareScreen(canvas, options?)`, `pauseShareScreen()`, `resumeShareScreen()` and `stopShareScreen()`. Viewing uses `startShareView(canvas, userId)` and `stopShareView()`, or `attachShareView(userId, el?)` and `detachShareView(userId, el?)`, each of which gives back a `VideoPlayer`. State comes from `getActiveShareUserId()`, `getShareStatus()`, `getShareUserList()` and `isStartShareScreenWithVideoElement()`, and permissions from `lockShare(isLocked)` and `setSharePrivilege(privilege)`. According to the Zoom plugin's navigation guide, these are functions of `Stream`.

```js
const stream = client.getMediaStream(); // client is the VideoClient singleton
const userId = stream.getActiveShareUserId();
stream.startShareView(canvas, userId);
```